"Historical Income Statement" is Sheet 1 of the historical workbook in Task 2 of Anthropic's initiating-coverage skill. It covers revenue (total, and by segment if disclosed), cost of revenue or COGS, gross profit, and operating expenses broken out into R&D, Sales & Marketing and G&A. It continues with EBITDA, EBIT (operating income), interest expense or income, other income or expense, pre-tax income, income tax and tax rate, and net income. EPS and shares outstanding appear on both a basic and diluted basis. Undisclosed EBITDA is calculated as EBIT + D&A.